The worker-classification skill in Anthropic's employment-legal plugin opens its workflow with an intake, a set of questions about a proposed worker engagement. The intake is organized under six headings: the work, control, economics, the arrangement, the purpose or purposes of the classification, and jurisdiction. The jurisdiction heading holds a single question: "Where will this person physically perform the work?" The skill is published in the claude-for-legal repository on GitHub and is meant for prospective use only.